**Q: If I pass two roles to `anthropic_organization_users` in Terraform, I get users who have either one, right? And what happens with an empty list?**

That's right: the values are OR'ed together. The optional `roles` argument (List of String) of the `anthropic_organization_users` data source, part of the public beta Anthropic Terraform provider, filters to users whose `role` equals one of the values you supply. In a Console or API organization, this block returns both admins and developers:

```hcl
data "anthropic_organization_users" "builders" {
  roles = ["admin", "developer"]
}
```

The empty list needs care. Setting `roles = []` matches nothing, so it does not act as "any role". When you don't want to filter by role, leave the argument out.